Hannah shared the clinic's supply tracker with three colleagues this morning. By lunch, one of them writes, "I can leave notes on it, but how am I supposed to tick things off?" Hannah wonders whether the sharing went wrong.

The likely cause is the default role. The tracker is an artifact, something Claude built from a chat, and when a user adds teammates to a shared artifact such as a tracker in Claude, anyone added starts as a commenter.

If Hannah wants more than comments from someone, she has to choose a different level of access for that person. Making a colleague a contributor lets them enter information or check off tasks without being able to change the tracker itself. What can be shared in Claude depends on the user's plan.